**Q: Our marketing team has put a lot of work into setting up Jasper, and now half of us write in Claude. I assumed the Jasper plugin only carries over the brand voice and nothing else. Is that the case?**

No, brand voices are only one item of several. According to its Claude Marketplace listing, the Jasper plugin brings five kinds of material into Claude: your brand voices, audiences, style guides, knowledge as context, and product details. It also brings agents for two purposes, GEO and multi-language translation. Several of the plugin's tool names line up with those items, including `get-jasper-brand-voices`, `get-jasper-audiences`, `get-jasper-style-guides`, `search-knowledge-base`, `get-jasper-agents` and `run-jasper-agent`.